**Q: My understanding is that with Claude on Amazon Bedrock, the prompts, the responses and the model computation all run inside AWS's security boundary. Have I got that right?**

That matches Anthropic's description. With Claude on Amazon Bedrock, the API option in which AWS fully manages Claude models, Anthropic says that inputs, outputs, and inference run inside the AWS security boundary that the customer controls. Inputs are what is sent to the model, outputs are what it returns, and inference is the model's processing that turns one into the other. Anthropic adds that this arrangement supports international data locality, and it sums up the Bedrock option as "Frontier models inside the AWS security boundary."